**Skipped searches and long outputs that hit the limit**

Two symptoms on Claude Fable 5.1 trace back to the same setting. An agent that replies from memory when it has search or retrieval tools may be running at `low`, where those tools are invoked less frequently. A lengthy deliverable that is slow to arrive or reaches `max_tokens` may be running at `xhigh` or `max`, where extended thinking can precede the writing. In both cases, the value to check is the effort level.